**Working with federation issuers from Python**

Requests about federation issuers go to /v1/organizations/federation_issuers, where the URL joins the two words with an underscore. In the Anthropic Python SDK, the beta attribute path splits them into `federation.issuers`. Creating and updating an issuer use POST, and reading or listing uses GET. A listing comes back as `SyncPageCursor[BetaFederationIssuer]`; each single-issuer operation gives a `BetaFederationIssuer`. The methods `create`, `retrieve`, `update` and `list` are found on `client.beta.organization.federation.issuers`.

```python
issuers = client.beta.organization.federation.issuers
new_issuer = issuers.create(**params)
existing = issuers.retrieve(federation_issuer_id)
changed = issuers.update(federation_issuer_id, **params)
everything = issuers.list(**params)
```